**Is there an endpoint that returns recently removed plugins for a Claude Enterprise organization?**

There isn't. The Plugins API never reports deletions: a plugin that was deleted is just missing the next time you call `GET /v1/organizations/plugins`.

The Compliance API Activity Feed, your organization's event log, covers part of the gap. It emits `claude_plugin_deleted` when a plugin is deleted on its own, through the API or in claude.ai. You get no per-plugin event when a plugin goes away through a Git synchronization, through deletion of its marketplace (which yields one `marketplace_deleted` event), or through deletion of a member's account or the organization. To catch those cases, periodically list the whole inventory again and compare it with your previous copy.